**Sensitivity label blocking in Claude**

Sensitivity label blocking is a Claude feature that Anthropic announced on November 18, 2026, as a public beta rolling out on Enterprise plans. An organization picks Microsoft Purview sensitivity labels, which are labels that Microsoft 365 files and email can carry. Claude then won't read the content of files and email that carry one of the chosen labels. Anthropic describes the block as working on a best-effort basis.